**Asking Claude for the numbers**

Hana freelances for a cookbook publisher and already uses Claude on Google Cloud's Vertex AI to answer questions about recipes. To add meaning-based lookup, she plans to prompt Claude to turn each recipe passage into a list of numbers that she can store and compare.

That plan won't work, because Claude can't generate embeddings directly. An embedding is a list of numbers representing the meaning of a text, and it has to come from a separate, specialized embedding model. A RAG (retrieval-augmented generation) system built with Claude therefore involves two models. The embedding model converts the recipe chunks and the reader's question into embeddings so that the relevant chunks can be found, and Claude receives those chunks with the question in its prompt. The Claude Academy course on Vertex AI uses `text-embedding-005`, called through the Google GenAI SDK (`pip install google-genai`).